**Download File on Claude Platform on AWS**

Claude Platform on AWS serves the beta Files API's Download File endpoint at `aws-external-anthropic.$AWS_REGION.api.aws`. The curl request is signed with AWS SigV4 through `--aws-sigv4`, with the AWS access key ID and secret access key given in `--user`. The session token goes in `x-amz-security-token` and the workspace ID in `anthropic-workspace-id`.

```bash
curl https://aws-external-anthropic.$AWS_REGION.api.aws/v1/files/$FILE_ID/content \
    -H 'anthropic-version: 2026-10-21' \
    --aws-sigv4 "aws:amz:$AWS_REGION:aws-external-anthropic" \
    --user "$AWS_ACCESS_KEY_ID:$AWS_SECRET_ACCESS_KEY" \
    -H "x-amz-security-token: $AWS_SESSION_TOKEN" \
    -H "anthropic-workspace-id: $ANTHROPIC_AWS_WORKSPACE_ID"
```